**`alwaysLoad` in MCP server config**

`alwaysLoad` is an option in the config of an MCP (Model Context Protocol) server in Claude Code, added in version 2.1.121 (April 28, 2026). When it is `true`, all tools from that server skip tool-search deferral and are always available. The same version changed startup handling too: MCP servers that hit a transient error while starting began retrying automatically, up to 3 times, instead of staying disconnected.

```
"alwaysLoad": true
```